**Q: If I run the exact same query twice against Snowflake, do I pay twice? And how do I force it to actually re-run when I want fresh numbers?**

Identical queries from the same role hit Snowflake's result cache for free, with no warehouse time used, according to the snowflake-api skill's reference in Anthropic's claude-tag-plugins repository. The behavior is controlled by the session parameter `USE_CACHED_RESULT`, which defaults to `"true"`. When you need fresh data, set it to `"false"` in the `parameters` object of your Snowflake SQL API v2 request to bypass the cache:

```json
"parameters": { "USE_CACHED_RESULT": "false" }
```